"Which request comes first?" asks a new hire who is wiring a Claude agent into a property-management dashboard. His notes list two calls, one that starts a run and one that defines the assistant, and he planned to start the run and describe the assistant afterwards.

In Claude Managed Agents (beta header `managed-agents-2026-04-01`), the order is fixed: a session needs an agent that already exists. Creating the agent is the required first step.

1. Send `POST /v1/agents` with the agent's definition, such as its `name`, `model` and `tools`. The response contains an ID like `agent_abc123`.
2. Send `POST /v1/sessions` and reference that ID in the `agent` field:

```json
{
  "agent": { "type": "agent", "id": "agent_abc123", "version": 1 },
  "environment_id": "env_abc123",
  "async_tools": { "type": "enabled" }
}
```

The shorter `"agent": "agent_abc123"` is accepted too. Both forms point to an agent that was created beforehand.